**Briefing: the Myrealtrip and AICX session at Code with Claude**

*Presenters and setting.* Myrealtrip and AICX were billed together for a session at Code with Claude, described on a session page at claude.com. That page also carried the day's agenda, which opened with check-in and breakfast from 08:30 to 09:30 and ended with a closing reception from 15:45 to 18:00.

*The case study.* According to the description, the talk was to be built around one concrete task: calculating airline refund fees. Myrealtrip and AICX planned to explain how they solved the problems that appeared when a large language model (LLM) was asked to handle the math. The description names three such problems:

- Latency is the time that a system takes to return an answer.
- Consistency is whether the same input yields the same result each time.
- Testability is how readily a system's output can be checked for correctness.

The description refers only to "the LLM" and does not identify a model or version.

*The wider question.* After the refund fee example, the presenters said they would "extend the same lens to teams." This second part was to discuss what an AI-native operating model looks like "when the bottleneck is no longer writing code, but deciding what to ship." A bottleneck here means the step that limits how fast the rest of the work can move.

*A neighboring session.* The term AI-native also appeared in the agenda in "Building AI-native across industries with NTT, Mizuho and Mercari," scheduled for 10:00 to 10:30 on the Founder stage with Carlos Donderis of Mercari, Takashi Ebihara of NTT Inc and Tatsuto Fujii of Mizuho Financial Group, Inc.